To have Claude reorder results automatically each time a hybrid search (BM25 plus vector) finishes, the Python example in Claude Academy's Vertex AI course hands the reordering function to the retriever when creating it. The two indexes come first as positional arguments, and the function follows by keyword:

```python
retriever = Retriever(bm25_index, vector_index, reranker_fn=reranker_fn)
```

The initial search runs, and the call to the function follows on its own. `Retriever` is part of the course's example code, and the keyword argument that enables this re-ranking step is `reranker_fn`.